Delivering certificates to a self-hosted Claude Managed Agents server that runs on Kubernetes takes three steps when the server uses `oauth_exchange` for short-lived model gateway tokens. Create a Secret containing the certificate files, plus the client secret if there is one. Tell the server chart the Secret's name through `server.extensionFiles.secretName`. Then change `cert_file`, `key_file`, and `secret_file` in the credential settings so that each refers to its file's path under `/run/cma-server/extension-files/`.